Starting a new commerce agent, carrying on with it, and reviewing an existing one are covered by four Claude Code commands. A new project begins with a request such as the following, which triggers questions about the stack, a playback of the plan, and then the build:

```bash
/scaffold-commerce-agent a shopping assistant for our store
```

Later work uses `/add-commerce-flow` and `/author-commerce-evals`; an agent built earlier goes to `/review-commerce-agent`. A request that fits a command's description runs it without the name being typed. All four belong to the commerce-builder plugin in anthropics/commerce-agents.